Someone holding AWS credentials (access key ID, secret access key and session token), a region and a workspace ID can look up an OpenTelemetry destination by its `tdst_...` ID with a SigV4-signed request:

```bash
curl https://aws-external-anthropic.$AWS_REGION.api.aws/v1/organizations/telemetry_destinations/$DESTINATION_ID \
    -H 'anthropic-version: 2026-10-21' \
    --aws-sigv4 "aws:amz:$AWS_REGION:aws-external-anthropic" \
    --user "$AWS_ACCESS_KEY_ID:$AWS_SECRET_ACCESS_KEY" \
    -H "x-amz-security-token: $AWS_SESSION_TOKEN" \
    -H "anthropic-workspace-id: $ANTHROPIC_AWS_WORKSPACE_ID"
```

The region appears in both the host name and the signing string, as does `aws-external-anthropic`. This is the Claude Platform on AWS form of the beta Retrieve a Telemetry Destination call.